`BetaSystemMessageParam`, the class for beta system messages in the Claude API PHP SDK for API version `2026-10-21`, is the only message class with `clearAt` and `outputConfig`. When `BetaMessageParam::with()` is called for a user or an assistant message, it drops both values. The `ClearAt` enum followed the field to its new class:

| Before | After |
| --- | --- |
| `BetaMessageParam\ClearAt` | `BetaSystemMessageParam\ClearAt` |

The beta classes are in the `Anthropic\Beta\Messages` namespace.